**My token math is fine, so can I attach all 80 photos?**

*An experienced developer building a real estate listing tool:* I counted tokens and I'm comfortably inside the context window. Anything else stopping me from putting a whole photo set into a single Claude call on Amazon Bedrock?

**Answer:** Possibly: the size of the request in bytes. Bedrock limits request payloads to 20 MB, and that cap is separate from the model's token limit. A call carrying many images, or large documents, might reach 20 MB while its token count is still within bounds.

Measure the payload as well as the tokens before sending. If the photo set pushes the request past 20 MB, it can't go in one call, however much of the context window remains unused.